**Choosing a version of Claude's bash tool**

The bash tool on the Claude API lets Claude request shell commands that your application runs and reports back. A request selects the tool version through the `type` field, and two versions exist.

| | `bash_20250124` | `bash_20241022` |
| --- | --- | --- |
| Status | Current | Earlier |
| Models | Claude Sonnet 3.7 (retired) onward, including all current Claude models | Only the October 2024 Claude Sonnet 3.5 model (retired) |
| Beta header | None | `anthropic-beta: computer-use-2024-10-22` |
| SDK access | Regular `client.messages.create`, as below | Beta namespace only |

**If you are starting a new integration,** pick `bash_20250124`. No header is involved, and any current Claude model accepts it.

**If you inherit code that sends `bash_20241022`,** it is tied to one retired model. The `computer-use-2024-10-22` header and the call through the beta namespace are there because that version demands them. A current model needs `bash_20250124` instead.

In the Python SDK, a request with the current version looks like this:

```python
client = anthropic.Anthropic()

response = client.messages.create(
    model="claude-opus-5-6",
    max_tokens=1024,
    tools=[{"type": "bash_20250124", "name": "bash"}],
    messages=[
        {"role": "user", "content": "List all Python files in the current directory."}
    ],
)
```

Declaring the tool does not give Claude a shell. Claude's part is limited to deciding which command to run. The shell process, the timeout and the safety checks all belong to your application, so plan to build those three pieces alongside the request above.